Priya, a solo contractor, has agreed to build a small panel that runs inside a client's video meetings. She works with Claude and wants reference material on getting such an app running on her own laptop before anything is deployed.

That material is in the Zoom plugin, found under `partner-built/zoom-plugin` in Anthropic's `knowledge-work-plugins` repository on GitHub. It is a Claude plugin for planning, building and debugging Zoom integrations, and she installs its directory as a local Claude plugin. One of its skills, `zoom-apps-sdk`, contains a Debugging Guide at `troubleshooting/debugging.md`.

The Debugging Guide covers three subjects for Zoom Apps: local development setup, configuration of ngrok (a tool that gives a local server an HTTPS tunnel), and browser preview, which means testing the app's interface outside Zoom with mock data.